Carlos was sure he had chosen Opus with `/model` yesterday, yet today's new Claude Code session opened on another model. A support colleague walked him through the known causes.

* **A one-session pick.** Pressing `s` in the `/model` picker, or launching with `--model`, lasts for one session. Pressing `Enter` in the picker saves a default.
* **A setting with higher priority.** Project settings, managed settings, `ANTHROPIC_MODEL` in the shell, or the organization default can win over the pick.
* **A failed save.** The choice may not have been saved.
* **A resumed session.** Resumed sessions have their own rules and normally keep the model they were saved on.
* **A newer model.** It may have replaced the pick. Saving a full ID, as with `/model claude-opus-5-5`, keeps the terminal on one version.

Carlos remembered pressing `s`. He reopened the picker, selected Opus, and pressed `Enter`.